The `alias_httpx()` call in the `httpx2` package remaps two module names for an entire Python process: afterwards, `import httpx` yields `httpx2` and `import httpcore` yields `httpcore2`. This matters for the `anthropic` Python SDK 1.x, whose HTTP layer moved from `httpx` to `httpx2`, its maintained, API-compatible fork. With the alias active, the application's existing `httpx` import lines stay as written. The call is for applications, never libraries, and it has to execute before anything imports `httpx` or `httpcore`.

```python
import httpx2

httpx2.alias_httpx()
```